**Q: What regex flavor does Claude Code's Grep tool use? Searching Go code for `interface{}` isn't working as typed.**

It uses ripgrep's regex syntax, because the Grep tool is built on ripgrep. Characters that have special meaning in a regex need escaping to match literally, and that includes the braces in your search. To find `interface{}` in Go code, the pattern is:

```
interface\{\}
```

When ripgrep rejects the input, whether the pattern, the glob, or the file type, the tool returns an error containing ripgrep's own diagnostic. Claude can read it, fix the input, and search again. On macOS, Linux, and WSL the Grep tool is absent by default, and searches there run through `grep` in the Bash tool unless Grep has been restored.